Input tokens are the figure to watch when Claude pulls a `get_weather` definition into context in the middle of a conversation. That definition is counted exactly as a tool definition sent up front would be. Inspecting `usage.server_tool_use` for a tally of searches turns up nothing, since no such field exists in the object. The explanation is that the Claude API tool search tool, which found and loaded the definition, has no separate server tool metering.